**Responsibility map: who does what around Access Transparency**

Several parties touch Access Transparency, the Claude Platform feature that reports human access to covered content by Anthropic personnel through the Compliance API Activity Feed. Each has a distinct job.

**The Anthropic account representative** handles entry and status. An organization that wants the feature requests it there, and one that is unsure whether it is enabled asks the same person. Once it is on, neither the Claude Console nor the API offers a way to turn it off.

**A platform operator**, meaning a business that serves Claude to its own end users, starts from a different position. A request alone does not make the feature available to platform deployments, though attaching a customer-managed key can enable it. An operator that offers Enterprise Frontier Safeguards to its customers follows dedicated guidance on when and where Access Transparency turns on. Operators should bring their use case to the account representative.

**The cloud KMS audit log** matters only to organizations that also use customer-managed encryption keys (CMEK). CloudTrail, Cloud Audit Logs, or Azure Monitor records Anthropic's use of the key and independently confirms usage patterns. It cannot be used to tally human reads, because short-lived key caching means a given read does not necessarily cause a distinct decryption entry.

**The Activity Feed** holds the per-access record, as `anthropic_access` events.

**Your own engineers** perform the integrity check. The transparency log (beta) keeps the organization's Access Transparency events in an append-only, signed form and covers events recorded after its creation. Tampering is detected when your team verifies its inclusion and consistency proofs on systems that your organization operates.